**Q: My understanding is that Claude's Geekbot connection is read-only for standups, so it can show reports but not post or change them. Have I got that right?**

No. The Geekbot integration in the Claude marketplace includes tools that write as well as tools that read. For standups themselves there are `create_standup`, `list_standups` and `get_standup_participation`. For the reports that people submit, there are `post_report`, `list_reports`, `edit_report` and `delete_report`. That makes seven tools in this area, and four of them (`create_standup`, `post_report`, `edit_report` and `delete_report`) create, change or remove something. Geekbot is an assistant for Slack and Microsoft Teams, and using it with Claude requires a Geekbot paid plan.